An instructor is preparing a classroom exercise on retail assistants. His students have no API keys and no cloud accounts, yet he wants them to step through how an agent handles a turn.

Anthropic's commerce-agents repository allows this. Either of its two agents, the shopping agent that a business embeds for customers or the merchant agent that staff use for the back office, can be driven with no credentials at all by scripting the model with `commerce_common.testing.FakeClient`. The scripted model stands in for a real one, so the students need no key for the Anthropic API or any cloud platform. A scripted run is not a live conversation, and the repository's deployment guide advises running a live one on the target platform before relying on that platform.